# Troubleshooting guide: new behaviour after updating to Claude Code 2.1.337

Some deliberate changes in version 2.1.337 of Claude Code, Anthropic's agentic coding tool, can look like faults. Each symptom below is matched to its cause.

**A `claude -p` or SDK run exits 1 with `is_error: true`.** One possible cause is new in this release: runs end this way when auto mode, which checks Claude's actions for safety, could not check an action. To opt out, set `CLAUDE_CODE_DISABLE_UNCHECKED_ACTIONS_ERROR=1`.

**Plugin options are refused.** Find out whether your organization blocks the plugin. If it does, `/plugin install`, `claude plugin install --config` and `claude plugin configure` all decline options for it.

**Pressing ← or running `/background` is refused.** Check how the session authenticates. The refusal applies when the session takes `CLAUDE_CODE_OAUTH_TOKEN` from your shell while your saved login is for a different organization.

**A re-opened session on a self-hosted runner is released earlier than before.** When such a session has nothing to run, the runner now releases it at `--release-idle-session-min` if that is sooner. The runner's `ready_idle_sessions` metric gives a count of these sessions.

**Lines in the conversation start with ∷.** The mark is intentional. It now opens most warnings, errors and notices so that a reader can separate them from Claude's replies. Because it covers most such messages and not all of them, an unmarked line can still be a notice.